Idle sessions can be deleted permanently on devices whose profile contains nothing but expired settings, in third-party (3P) deployments of Claude Desktop. From v4.16336.0 (released 2026-11-03), such a profile stopped setting aside the Admin Console's configuration, so that configuration's retention periods apply. It also stopped locking local settings. The underlying change was that the app ignores, rather than treats as an error, a setting kept beyond its deprecation date, such as `organizationPluginsUrl`.